A custom tool's `input_schema` in Claude Managed Agents (beta) takes the JSON Schema keywords that MCP servers commonly emit, `additionalProperties` and `title` among them. Two groups are rejected. Reference keywords such as `$ref` are refused at any depth of the schema, and `oneOf`, `anyOf`, and `allOf` are refused at the top level. This schema uses only accepted keywords:

```json
{
  "type": "object",
  "title": "OrderLookup",
  "properties": {
    "order_id": { "type": "string" }
  },
  "required": ["order_id"],
  "additionalProperties": false
}
```